**Scoping memo: which chores a housekeeping agent can take on**

We want an agent on Claude Managed Agents (beta, header `managed-agents-2026-04-01`) to tidy our workspace from a `limited` cloud sandbox. This memo rules on the proposed chores.

**Editing notes in mounted memory: approved.** Memory stores mounted under `/mnt/memory/` appear as files, and the agent may read and write them within each store's access mode. The sandbox's memory restrictions concern Claude API calls only.

**Pruning memory through the Claude API: declined.** Creating, updating or deleting memory stores or memories already returns 403 with any key, and so does archiving a store or redacting a memory version. Reading stores, memories or memory versions with another organization's key will also return 403, in stages from December 14, 2026.

**Relabeling vault credentials: declined.** An edit limited to `display_name` or `metadata` returns 403, as does creating or updating a vault. The names are `displayName` in Java and PHP, and `DisplayName` and `Metadata` in C# and Go. The error comes in stages from December 14, 2026 for another organization's key and at a later date for the session's organization's key.

**Swapping credentials to rescue the declined chores: declined.** A Claude API access token fails wherever an API key fails, and other Claude credentials from another organization fail on every listed call. Putting a self-hosted worker in the sandbox adds a failure, because its tool results travel as session events, which are restricted too.

The declined chores will run outside the sandbox.